**My agent pulls in a huge table when it only needs one column. I was going to hard-code a filter into the tool. That fully solves it, right?**

Only partly, according to Anthropic's April 2026 article on agent harness design. The article uses this very case: the whole table lands in context and Claude pays the token cost for every row it doesn't need. Routing every tool result through the context window can be slow, costly and unnecessary when the result only needs passing to the next tool or only a small slice matters.

Hard-coded filters in tool design can tackle this. But the harness, meaning the software scaffolding around the model, is still making an orchestration decision that Anthropic says Claude is better positioned to make. The article's alternative is a code execution tool.